**Q: Reading a message returns 404. We offer EFS to our customers. Where else can I find it?**

That depends on who holds the bucket. For a platform offering Enterprise Frontier Safeguards (EFS) to its customers on Claude Platform, a 404 error on reading a message leads to one of two paths:

- **You hold the bucket.** Look in it for the message's Transcript.
- **Your customer holds the bucket.** The review is theirs to do.

So before spending more time on the failed read, work out which bucket is involved. With your own bucket, the Transcript is the thing to search for, and with the customer's bucket, you hand the matter over.